**Our dashboard shows blank file names on access-denied events. Is this a bug in the Compliance API?**

No, the blank is deliberate. On the `claude_file_access_failed` activity returned by `GET /v1/compliance/activities`, the `filename` field is deprecated and marked not to be used. It is always empty, because the file's display name is intentionally omitted from this record. No request option will fill it in, so remove it from your dashboard. Identify the file with `claude_file_id` instead, which every one of these activities carries, for example "claude_file_01HX...". The optional `claude_artifact_id` and `claude_project_id` fields tell you which artifact or project the user went through, if any.